**I filter my Claude Enterprise reports down to a handful of people with `user_ids[]`. Do I need to look up different IDs for the new API?**

You don't. In the beta Usage and Cost Analytics API, the filter is called `actor_ids[]`, and it takes the tagged `user_...` IDs that you already pass to the legacy reports. Rename the parameter and keep your stored ID list as it is.

The word "actor" refers to the identity that made a request. Most filter names carry over unchanged from the legacy Claude Enterprise reports to `/v1/organizations/analytics/usage` and `/v1/organizations/analytics/cost`, so `user_ids[]` is an exception that is easy to miss when you port your query strings.